"Skip the basement, actually," a contractor types while a renovation estimator runs a slow cost calculation. The developer appended that text to the last message, and it vanished. The app is based on Anthropic's Python async tool loop tutorial for the Claude Messages API, which sends one user message at the start. Its `add_results` helper expects only results in the last message and rebuilds that message.

Accepting more messages takes three changes. Store the user's text separately from the results. Let the helper build each `user` message, placing the text after the results. Stop waiting as soon as the user writes, in both places where the loop waits: while it holds a `wait` call unanswered, and after Claude has ended its turn with a call still running.